**Q: If my worker restarts or the network hiccups while I'm streaming a Claude Managed Agents session, I can just pick the stream back up where it stopped, right?**

Don't count on that. Streaming session events with `client.beta.sessions.events.stream` in the Python SDK uses a long-lived server-sent events (SSE) connection, and your process has to stay alive for the whole turn. It can't pause and resume across gaps. A network blip at the wrong moment can drop you mid-stream with no clean way to recover where you left off.

For a worker that may restart partway through a turn, poll with `client.beta.sessions.events.list` instead. Polling is stateless and survives process restarts, though you only see progress each time you poll.